**Half our services use Amazon Bedrock and half use bedrock-runtime. Which Claude Mythos version has classifier refusals listed on both?**

Only Claude Mythos 5.1. Claude Mythos 5 appears on Amazon Bedrock but not on Amazon Bedrock (bedrock-runtime), and Claude Mythos 5.2 is the reverse. This concerns the Messages API, where a classifier refusal is a normal response that ends with `stop_reason` set to `refusal` because a safety classifier declined the request. Beyond the two Bedrock platforms, Claude Mythos 5.1 is listed on Claude Models on Google Cloud and Microsoft Foundry (hosted on Anthropic). The third AWS option, Claude Platform on AWS, doesn't list it, and neither does Microsoft Foundry (hosted on Azure).